**Stopping unprompted Claude Tag replies across a Slack channel**

If Claude Tag keeps answering channel messages that weren't meant for it, post `@Claude only respond in this channel when someone @-mentions you directly.` Claude acknowledges the request and makes a channel-wide change, not a personal one: the channel's **How Claude participates** setting becomes **Only when @-mentioned**. Existing conversations are an exception, because replies in threads Claude already joined still reach it. Quiet those one by one by posting `@Claude only respond when I @-mention you` in each thread.